`inp.get(...)` is how the host-side Python handlers in the Claude Cookbook's MongoDB Atlas fraud-review agent (Claude Managed Agents) fill in optional custom-tool inputs. `inp` is the input dict of a tool call. For `hybrid_search_similar_frauds`, `k` defaults to 5 precedents. For `record_decision`, `confidence` defaults to 0, `risk_factors` to an empty list and `escalated` to False.

```python
inp.get("k", 5)
inp.get("confidence", 0)
inp.get("risk_factors", [])
inp.get("escalated", False)
```